**AI diligence statements and policies that treat AI as suspect**

AI diligence statements ask people to say openly how AI contributed to their work and to take responsibility for the final output. Organizations that want these statements should avoid policies that treat AI use as inherently suspect. The goal is responsible use, and responsibility requires honesty. Anthropic's AI Fluency guidance warns that a culture which penalizes honesty will not get responsibility either.